A security engineer is reviewing a pipeline in which Claude Code processes repositories submitted by strangers. His worry is prompt injection, meaning instructions embedded in content that the agent reads. If such text led the agent to run malicious code, that code would execute inside the container and could attempt exploits against the kernel, which a standard container shares with the host.

Running the container under gVisor makes the attack surface much smaller. gVisor intercepts system calls in userspace and handles most of them in its own compatibility layer. Malicious code would therefore need to exploit gVisor's userspace implementation first, and it would have only limited access to the real kernel. gVisor's isolation is rated excellent when it is set up correctly, and the same reasoning covers Agent SDK applications that run in containers.